Facilitators at a consulting firm keep asking for a voting tool they can open without leaving Zoom itself. Lucas, the firm's only programmer, describes the idea to Claude, which has the partner-built Zoom plugin from Anthropic's knowledge-work-plugins repository.

The deciding detail is where the tool runs. The plugin's Query Routing Playbook, which guides the `zoom-general` skill in matching queries to specialized skills, lists the signal "App runs inside Zoom client" and routes it to `zoom-apps-sdk`. That skill covers the "In-client app model and APIs".

The opposite arrangement has a different route. Embedding full Zoom meetings or webinars goes to `zoom-meeting-sdk`, for meeting runtime integration. Lucas wants his app inside the Zoom client, so `zoom-apps-sdk` is the match.